The Webull plugin for Claude lets a user with a connected Webull account ask questions and manage watchlists without leaving the chat. The questions can cover account balances, positions, real-time quotes, historical price bars, K-line charts, futures and options data, and analyst ratings and price targets. Watchlist management happens in the same conversation as those questions.